# Pairing Session: Wiring a Forecast Skill into a Slide Generator

*Two developers extend a Python SDK service that calls the Claude Messages API.*

**Mira:** I wrote a custom Agent Skill, a folder of forecasting instructions and scripts. I haven't filled in the frontmatter `description` in `SKILL.md` yet.

**Tomas:** It can't be empty. It also can't contain XML tags, and the maximum is 1,024 characters.

**Mira:** Then I'll upload it to the Default Workspace.

**Tomas:** You said it has to stay separate from other teams' work. Every service account can use the Default Workspace, and so can every user whose organization role allows API access, beyond the workspaces they were added to. Give it a dedicated workspace.

**Mira:** Do the spreadsheet, slides and forecast need three requests?

**Tomas:** One request can carry all three Skills. List each in `container["skills"]` with `type`, `skill_id` and `version`, and include the code execution tool.

```python
client = anthropic.Anthropic()
skill_id = "skill_01AbCdEfGhIjKlMnOpQrStUv"

skill = client.skills.retrieve(skill_id=skill_id)
print(skill.display_name, skill.latest_version_id, skill.created_at)

response = client.messages.create(
    model="claude-opus-5-6",
    max_tokens=4096,
    container={
        "skills": [
            {"type": "custom", "skill_id": skill_id, "version": "latest"},
            {"type": "anthropic", "skill_id": "xlsx", "version": "latest"},
            {"type": "anthropic", "skill_id": "pptx", "version": "latest"},
        ]
    },
    messages=[{"role": "user", "content": "Forecast sales and build a slide deck"}],
    tools=[{"type": "code_execution_20250825", "name": "code_execution"}],
)
```

**Mira:** What is the `retrieve` call for?

**Tomas:** It fetches one Skill's details. We log the display name, the newest version ID and the creation time before the request goes out.